Ines runs a two-person studio that builds booking sites for dance schools. She has started using Claude Code and wants to write a file of instructions for it, but she has no idea what a working one looks like. She would rather read something people actually use than an invented sample.

The GitHub repository anthropics/claude-code-playground has a place for this. Its `claude-code/claude-md/` directory collects real `CLAUDE.md` files that people on the team use. The layout is one folder per file, so Ines can open a folder and study a single setup at a time.

The directory sits inside `claude-code/`, which shows how people on the team configure Claude Code, next to `hooks/`, `settings/`, `workflows/` and `mods/`. The repository describes all of these as personal setups shared as-is, not recommendations.